**Background tasks in unified Claude**

The unified Claude experience puts chat and Claude Cowork in a single conversation, and its more involved tasks keep running in the cloud after you close your laptop or leave the page. When you come back to a finished task, the result is waiting in the conversation. One exception applies: a task that requires files or apps on your computer needs Claude Desktop to remain open. Unified Claude is available on Pro, Max, and Ultra plans, and on Team and Enterprise plans where **Chat and Cowork unified** is turned on.